**Q: I thought every change to a user's personal Claude settings was logged, but some never appear. Am I missing events?**

A: Probably not, because only certain settings are recorded. In the Claude Compliance API feed (`GET /v1/compliance/activities`), `claude_user_settings_updated` records that a user updated their personal settings, limited to changes to:

- `account_advisor_memory_enabled`
- `analysis_tool_enabled`
- `artifacts_enabled`
- `claude_code_pr_steward_enabled`
- `claude_code_pr_steward_instructions`
- `claude_code_workflows_enabled`
- `cli_op_permissions_enabled`
- `conversation_preferences`
- `cowork_global_instructions`
- `enabled_saffron` (memory, when saved for one organization)
- `google_calendar_integration_enabled`
- `mcp_tools_enabled`
- `past_chat_search_enabled` (when saved for one organization)
- `web_search_enabled`

Older events may also list other settings, so expect additional setting names when you read back through history.